# Reviewer's Checklist: Required Elements of a Task 3 Valuation

Anthropic's financial-services repository on GitHub states that its agents draft analyst work product for review by a qualified professional. Someone reviewing a valuation drafted under the Task 3 (Valuation Analysis) workflow of the initiating-coverage skill can check it against what that workflow requires.

**Discounted cash flow (DCF) sensitivity, marked CRITICAL**

- Two price-per-share grids are present, each varying two assumptions at once.
- One grid sets the weighted average cost of capital (WACC) against the terminal growth rate, and the other sets revenue CAGR (compound annual growth rate) against the EBITDA margin of the terminal year.
- Both grids state their base case.
- The WACC grid is colored as a heatmap, with high values green, low values red and yellow between. In the workflow's sample grid, lower WACC and higher terminal growth each produce a higher price.

**Peer selection**

- The set contains 5-10 companies, for example direct competitors, adjacent players, regional competitors and firms with a similar business model.
- A written rationale accompanies each one.

**Comparable companies table, mandatory format**

- The columns are company, ticker, market cap ($B), EV/Revenue LTM and NTM, EV/EBITDA LTM and NTM, P/E NTM, revenue growth and EBITDA margin. EV is enterprise value, LTM is Last Twelve Months and NTM is Next Twelve Months.
- Peers take one row apiece, and the target company has a row apart from them.
- A note gives the market data date, the LTM and NTM definitions and the sources.
- Five summary rows cover every column: maximum, 75th percentile, median, 25th percentile and minimum. The workflow marks this summary CRITICAL and MANDATORY.